**Is Claude batch processing covered by zero data retention?**

*Batches are just Messages requests sent in bulk, so our ZDR arrangement covers them too, right?*

No. Batch processing on the Claude API (`/v1/messages/batches`) is not eligible for zero data retention, whether Legacy ZDR or Enterprise Frontier Safeguards (EFS) ZDR, and it is not eligible for HIPAA readiness either. Batches run asynchronously, which requires storage, and the retention period is 29 days. Standard calls to `/v1/messages` are eligible for both ZDR and HIPAA readiness, but that eligibility does not carry over to the batch endpoint.

You may also see refusals: under EFS ZDR, or with Anthropic Human Review turned off, the Batch API refuses new batches for some organizations.